Some token requests from a pest control company's routing agents ask for no particular permission, and the developer's handler crashes on the empty value.

These agents run in a self-hosted Claude Managed Agents deployment, which trades workload authorization grants for access tokens. Each grant is a JSON Web Token (JWT) submitted under the JWT bearer grant type from RFC 7523. Two parameters go with it. `resource` identifies the MCP server, the tool server that the agent wants to call, and `scope` states the access being requested.

The handler has to allow for an absent `scope`. In that case the authorization server falls back to its own default scope and checks that the agent may have it. The missing parameter doesn't remove the check. With or without `scope`, the server also confirms that the agent may use the MCP server in `resource`.